**I figured that once a Claude model is enabled on Google Cloud, it works in any region. Can I just switch to the one nearest our office?**

Not safely without checking, because a model can be missing from a location. On Claude Models on Google Cloud (Google managed), which run on Google Cloud's Agent Platform, some Claude models are offered only on `global` or on multi-region locations such as `eu` and `us`, and not in specific regions. Whenever you change region, verify that your models are available in the new one. An unavailable model is one thing to check when Claude Code returns a "model not found" 404 error.